`phone:write:admin`, a Zoom classic OAuth scope, covers the Zoom Phone device APIs. The Zoom plugin for Claude (anthropics/knowledge-work-plugins) lists "Add a device", "Update a device" and "Delete a device" under it, together with "Assign an entity to a device" and "Unassign an entity from the device". The scope is also associated with "Reboot a desk phone", with the APIs that manage provision templates, and with "Delete firmware update rule".